**Some of our developers use Claude Code in a terminal, others in an IDE or Claude Desktop. Does the Compliance API label those differently?**

They share one label. Local sessions (those running on the user's machine, returned by `/v1/compliance/apps/sessions/local` for Claude Enterprise organizations) carry a `product_surface` value naming the product, and Claude Code is `claude_code` whether it ran in the terminal, Claude Desktop, or an IDE extension. Cowork in Claude Desktop is `cowork`, so that app can produce either value. The Claude Science desktop app appears as `claude_science`, and Claude in Chrome's classic side panel and scheduled shortcuts appear as `claude_in_chrome`. Coverage of those last two is in beta, while Cowork and Claude Code are stable.